**Q: Our team wants to vet third-party Claude Code plugins. Eval runs are isolated, so if a plugin passes its `claude plugin eval` suite, it's safe to approve, right?**

No. That plan rests on two mistaken assumptions. First, the isolation in `claude plugin eval` restricts what the agent under test (the Claude session that works on each case's prompt) can reach. It does not act as a boundary against the plugin's own code. Second, a passing suite is not evidence of safety in either direction. The scores measure how reliably the plugin leads Claude to the right outcome on the suite's cases. Evaluating a plugin is itself a trust decision, equivalent to `claude --plugin-dir`, so decide whether you trust a plugin before you run its evals.